Thursday arrives, and a bakery owner has nothing scheduled to post next week, a pile of unanswered customer reviews, and no idea which channel sold the most. Claude for Small Business covers this with two marketing workflows. `/social-content-engine` keeps the posting calendar full, and `/marketing-monday` runs on a weekly schedule for the numbers and reviews. She can also ask in plain words, "plan next week's content."

Next week's posts are drafted in her voice with on-brand graphics and cut into every format her channels need. Last week's sales by channel appear on one page alongside her marketing results. The week's new reviews get drafted replies. She keeps the final say, because the posts are staged for her approval and the review replies wait for her OK.